Finance users who work in Google Sheets, Slides, or Docs can bring internal research, filings, and market data into their work directly from the places where that material is held. They do it by opening Claude from the sidebar, with no need to move elsewhere. Anthropic's name for this product is Claude for Google Workspace.